**Both keys work for stats and stop. Which one is right?**

*On our self-hosted Claude Managed Agents environment, the queue stats call succeeds with the environment key and also with our organization API key. Is one of those a bug? Where should the script live?*

Neither is a bug. The queue statistics and stop endpoints for self-hosted Managed Agents (beta) accept either credential: the organization API key or the environment key.

The recommended combination is the organization API key, used from somewhere outside the worker host, such as your monitoring or operations tooling. Location matters because of what agents can reach. Once `ANTHROPIC_API_KEY` is set on the worker host, an organization-scoped credential is exposed to agent tool calls. Put the script on a separate machine and leave that variable unset on the hosts that run workers.